Click accuracy, meaning whether the model's clicks land where they should, is called the foundation of any computer use integration in Anthropic's May 13, 2026 guide "Best practices for computer and browser use with Claude." When clicks miss, nothing downstream works: forms don't get filled, buttons don't get pressed, and workflows fail. For the Claude 4.6 family and Claude Opus 4.7, Anthropic names one change as the single highest-impact optimization, and also one of the simplest: downscaling screenshots before sending them to the API.